# Troubleshooting Claude in Chrome setup

These entries cover Claude in Chrome, the extension that lets Claude operate websites in the browser.

**Symptom: you are trying to use the extension on a phone or in another browser.**
Only Google Chrome is supported. Mobile devices are excluded, and so are other browsers built on Chromium. In Google Chrome, get the extension from the Chrome Web Store with "Add to Chrome," sign in to your Claude account, pin it with the puzzle piece icon and the thumbtack next to "Claude," and grant the permissions.

**Symptom: the side panel shows the classic experience instead of a Claude Cowork session.**
On Enterprise, two things must be enabled by an owner or admin: Claude in Chrome and Cowork in the cloud. Ask your admin. On Pro, the Cowork version arrives when the rollout reaches you. Max, Ultra and Team plans already run the panel as a Cowork session.

**Symptom: Claude in Chrome is missing from the "Connectors" drop-down in Claude Desktop.**
Click your initials at the lower left, choose "Settings," locate Claude in Chrome and click "Configure." Turn the connector on, and install the extension if you do not have it yet.

**Symptom: the connector is listed, but a new desktop conversation does not use it.**
This is the default. The connector starts disabled, and you must enable it by hand in every conversation.

**Symptom: the side panel reads your tab but cannot do a task involving local files.**
Reading the current tab takes no extra setup. Work that involves your local files or your computer, or Claude driving Chrome from another surface, needs the Claude Desktop app open and connected. That requirement holds although the session runs in the cloud.